New calls can run and your next message leaves scripts open: on the primary thread, that is the effect of an `exhausted` error from a model request (a `session.error` with `retry_status` type `exhausted`) that acts as a stop in Claude Managed Agents (beta) with async tools. Because they are errors of this kind, the two causes that the errors page gives for `model_request_failed_error` are stops on the primary thread and don't end the scripts outright.